**Q: My company has two Claude organizations and accepted Anthropic's BAA in one of them. I assumed that protected the whole company and every Claude tool we use. Does it?**

It doesn't, on either count. Anthropic's Business Associate Agreement (BAA) covers only the single organization that accepted it, so your second organization isn't covered by the first one's acceptance. Within the covered organization, some features are still excluded. The exclusions include Claude Console, Cowork in the cloud, and features currently in beta such as Claude in Office, Claude Design, Claude Slides, and Claude Docs. These are examples of excluded features, so treat the list as partial.